`quickdesign video generate` starts a video job in the QuickDesign CLI (`@quickdesign/cli`). Its `--provider` flag takes `sora2`, `kling`, `seedance` or `ugc`, and it also takes `--prompt`. Options include `--image` or `--reference-image`, `--audio`, `--duration`, `--aspect-ratio`, `--resolution`, `--wait` and `-o`. One or more `--reference-image` flags activate Seedance 2.0 reference-to-video (r2v). The `ugc` provider requires both `--image` and `--audio`.

```bash
quickdesign video generate --provider seedance \
  --reference-image https://cdn.example.com/bracelet.jpg \
  --reference-image https://cdn.example.com/model.jpg \
  --prompt "@Image2 wearing @Image1, slow catwalk" \
  --aspect-ratio 9:16 --duration 5 --wait -o ./catwalk.mp4
```